**Null content, path, size and hash on a retrieved memory version**

Code that reads a memory's history through the beta Claude API on Amazon Bedrock may get a successful response in which `content`, `path`, `content_size_bytes`, and `content_sha256` are all `null`. That is how a redacted memory version looks when it is fetched. Redaction does not turn retrieval into an error, so the absence of a failure says nothing about whether the version was redacted; the `redacted_at` field of the `BetaManagedAgentsBedrockMemoryVersion` object answers that question.